Two new callback addresses, `https://eu.example.com/callback` and `https://example.net/callback`, get different treatment on a live OAuth app whose homepage and registered URIs are all under the proven domain `example.com`. The first shares that proven domain, so it's added without a review. The second is on a domain that the app hasn't used: it must be proven as well, and adding it starts a review. The domain rules of Sign in with Claude (beta) require a proven homepage domain in both cases.